Mei's back-office script prints a chunk of raw JSON where she expected a person's ID. The script logs details about staff requests for higher Claude spending caps, and she had assumed two of the nested fields were plain text.

The data comes from the Claude API's Get Spend Limit Increase Request endpoint, `GET /v1/organizations/spend_limit_increase_requests/{spend_limit_increase_request_id}`. Inside the `spend_summary` object of its example response, `scope` and `source` are each objects:

```json
{
  "scope": {
    "type": "user",
    "user_id": "user_01WxYzAbCdEfGhJkMnPqRsTu"
  },
  "source": {
    "type": "user",
    "user_id": "user_01WxYzAbCdEfGhJkMnPqRsTu"
  }
}
```

Both have `type` set to `"user"` and carry a `user_id`. Mei updates the script to read `spend_summary.scope.user_id` and `spend_summary.source.user_id` after confirming that `type` equals `"user"`. That value differs from the `"user_actor"` type shown on the `actor` object in the same example.